**Page width, font and header layout in build-dashboard?**

The `/build-dashboard` skill in Anthropic's Data Analyst plugin centers everything in a `.dashboard-container` that is at most 1400px wide, using `max-width: 1400px` and `margin: 0 auto`. The body font is a system stack. The `.dashboard-header` is a dark flex row that spreads its contents apart with `justify-content: space-between` and wraps them when space runs short.

```css
body {
    font-family: -apple-system, BlinkMacSystemFont, 'Segoe UI', Roboto, sans-serif;
}

.dashboard-container {
    max-width: 1400px;
    margin: 0 auto;
}

.dashboard-header {
    background: var(--bg-header);
    display: flex;
    justify-content: space-between;
    flex-wrap: wrap;
}
```

The header's dark background, `--bg-header`, is `#1a1a2e`.